Before handing converted instrument files to another team, a research data steward wants to check in Python that they match the official format.

The files are in the Allotrope Simple Model (ASM), a JSON-based standard for instrument data. The ASM schema overview in Anthropic's instrument-data-to-allotrope skill, from the bio-research plugin, sketches validation against the official schemas. It imports `json` and `jsonschema`, loads the output file and reads the schema URL from the manifest:

```python
import json
import jsonschema
from urllib.request import urlopen

with open("output.json") as f:
    asm = json.load(f)

schema_url = asm.get("$asm.manifest", {}).get("$ref")
```

The overview warns that this example is simplified and that real validation is more complex, because full validation requires resolving `$ref` references. The steward treats the snippet as a starting point and adds reference resolution.